Requests to the Safety Cases API, in beta on Claude Platform on AWS, authenticate with the caller's AWS credentials. The `anthropic-workspace-id` header is not needed for these calls, although `anthropic-version` still goes on each one. Region choice is free as well: pick the base URL of any region, because whichever one receives the request returns Safety Cases from all regions.